Tab completion for slash command arguments was added in Claude Code 2.1.335 (December 3, 2026). It covered six commands: `/model`, `/effort`, `/mcp`, `/advisor`, `/tui` and `/color`. The release also set a rule for the Enter key in those commands and in the `/plugin` and `/config` menus. Pressing Enter runs the text you typed, unless you have used the arrow keys to move to a row.